**I'm porting tool-handling code to Claude Managed Agents. An event came in with `evaluated_permission: 'ask'`. What do I send back, and which ID goes in it?**

Send a `user.tool_confirmation` event. The rule is the same for all three tool-use event types: `agent.tool_use`, `agent.mcp_tool_use` and `agent.custom_tool_use`. Put the ID of the event itself, `event.id`, into `tool_use_id`. That value typically looks like `sevt_...`, and a `toolu_...` ID is never the right one here. The `result` field carries your decision and takes either `'allow'` or `'deny'`. In the TypeScript SDK, an approval looks like this:

```ts
await client.beta.sessions.events.send(session.id, {
  events: [{
    type: 'user.tool_confirmation',
    tool_use_id: event.id,
    result: 'allow',
  }],
})
```